**INC-2101: how the regression was spotted**

The sample incident record INC-2101, a fictional write-up in Anthropic's "Ship Your First Managed Agent" workshop, explains how its N+1 query regression was detected. An N+1 regression is a change that makes code run one query per item where it previously ran one per request. According to the record, this line appeared 10 to 20 times for each request id:

```sql
SELECT ... WHERE cart_id = ?
```

The repetition began at the deploy timestamp. Grouping by request id revealed the duplicated query, and the start time matched the deploy.